A shipyard runs its Claude connection on one Kubernetes cluster and one standalone server. A planner has just asked Claude for a parts list, and the engineer wants to see which side handled it.

The `mcp-proxy` log of a Claude Enterprise MCP tunnel answers that. Read it within 2 minutes of the call, with each install's own cluster context, name and directory.

On Helm:

```bash
kubectl -n mcp-tunnel logs -l app.kubernetes.io/component=gateway \
  -c mcp-proxy --prefix --tail=-1 --since=2m | grep "request completed"
```

On Docker Compose:

```bash
docker compose logs --since 2m mcp-proxy | grep "request completed"
```

A request can arrive at either install. With several clusters or hosts, read the log on each one and repeat the call until each shows a new line, unless the procedure you are following names the install to test.